**How the Latency Optimization guide picks its levers**

The Claude Cookbook's Latency Optimization guide (November 2, 2026) narrows the field before testing, because trying every combination of latency levers would exceed a reasonable budget. Levers are sorted into those with no negative impact on cost or accuracy, those that don't fit the use case, and those that need further testing. Every combination of the shortlist is then run. Each product takes the fastest setting that clears its quality bar, judged on p90 time to first token (TTFT) for the phone line and p50 time to last token (TTLT) for the chat agent.